**Cowork projects: what they are and what they contain**

A Cowork project is a container for a recurring area of work. It gathers the local folders Claude reads and writes, standing instructions, useful links and a dedicated memory store in one place. A session that starts inside the project begins with that context already set up.

Each project bundles six items, and every one of them can be changed after the project is created:

| Item | Role |
| - | - |
| Description | States what the project is for |
| Folders | One or more local folders that Claude can read and write in the project's sessions |
| Instructions | Standing guidance applied to every session in the project |
| Links | Reference URLs that Claude can consult, such as documents, dashboards and repositories |
| Projects from Chat | Projects made in Chat (claude.ai) whose knowledge the Cowork project can draw on |
| Memory | A store scoped to the project that persists across sessions |

These items take effect when a person selects the project in the sidebar. That action starts a new Cowork session with the project's folders mounted and its instructions applied. Files that Claude creates land in the project's folders, and what Claude learns during the session is saved to the project's memory for next time.

Consider someone who prepares a monthly sales summary. The project might hold the folder of spreadsheets, an instruction about the preferred layout and a link to a dashboard. Each month's session opens with all three in place, and the finished summary appears in the folder.

One boundary shapes how projects can be used: a Cowork project lives on the user's computer. It isn't synced to the cloud, and it isn't shared with other people.